A request in the Claude Message Batches API, which processes Messages API requests asynchronously, has a short list of restrictions. It can't set `stream`, `speed` or `fallbacks`, and it can't set `max_tokens: 0`. Async tools are also unavailable, which covers the wait tool and the `status` field on a `tool_result`. Most other Messages API features work in a batch.